**New on the team, and confused: older notes say `cma-onprem`, newer ones say `cma-server`. Are these two separate components of self-hosted Claude Managed Agents?**

They are one thing under two names. Release 0.15.0 and earlier call it `cma-onprem`, and releases after 0.15.0 call it `cma-server`.

When you upgrade across that boundary, look for the old name in three places: scripts, imports, and alerts. Update any of them that name a command or an SDK helper package.

Kubernetes has a related step. Your server's Deployment may be named `cma-onprem`, in which case you set `earlierNames` to `true` in the server values file and use the earlier object names in commands. A Deployment named `cma-server` takes `false`.